**Q: Two Voyage AI models say "multimodal." How do they differ, and do I call them like the text ones?**

They use their own method: call them with `multimodal_embed()` in place of `embed()`. Both have a 32,000-token context length.

`voyage-multimodal-3.5` is the newer model. It vectorizes interleaved text, images, and videos, and it offers 256, 512, 1024, or 2048 dimensions, defaulting to 1024.

`voyage-multimodal-3` is its previous generation. It vectorizes interleaved text and content-rich images, including screenshots of PDFs, slides, tables, and figures, and its only dimension is 1024.

So a collection containing video calls for `voyage-multimodal-3.5`, and so does an index that needs a vector size other than 1024.